Museum visitors ask an audio guide questions about paintings, and the guide answers through Claude Models on Google Cloud (Anthropic managed). After a crowded exhibition weekend, its developer asks how long the weekend's encrypted records will occupy the museum's bucket.

These records come from Enterprise Frontier Safeguards (EFS), which is in beta. EFS requires the customer's own bucket for Sealed Safety Data: prompts, responses, and model reasoning, encrypted in Anthropic's format and unreadable to the museum's team.

On Claude Models on Google Cloud (Anthropic managed), Sealed Safety Data stays in the bucket for a limited time after the request is sent. This retention period is up to 28 days, so the period for a Saturday question ends no later than the Saturday four weeks on. In a Google Cloud Storage bucket, lifecycle rules delete each object after it's 28 days old and permanently remove it at least a day later.